**Decision guide: automatic or manual prompt caching in the Claude API (TypeScript SDK)**

The Claude API offers two places to put the `cache_control` marker that turns on prompt caching, and the placement decides who picks the cached block.

*Start with automatic caching.* It is the recommended approach. Set `cache_control: { type: "ephemeral" }` as a top-level parameter of `client.messages.create`, and the last cacheable block in the request is cached for you. The system prompt needs no restructuring and can remain an ordinary string:

```typescript
const response = await client.messages.create({
  model: "claude-opus-5-6",
  max_tokens: 16000,
  cache_control: { type: "ephemeral" },
  system: "You are an expert on this large document...",
  messages: [{ role: "user", content: "Summarize the key points" }],
});
```

*Choose manual cache control when you need fine-grained control over what is cached.* Here the marker is attached to specific content blocks. To mark the system prompt, write `system` as an array of text blocks and add the field to the block you want:

```typescript
const response = await client.messages.create({
  model: "claude-opus-5-6",
  max_tokens: 16000,
  system: [
    {
      type: "text",
      text: "You are an expert on this large document...",
      cache_control: { type: "ephemeral" },
    },
  ],
  messages: [{ role: "user", content: "Summarize the key points" }],
});
```

| Question | Automatic | Manual |
|---|---|---|
| Where does `cache_control` go? | Top level of the request | On a content block |
| Which block is marked? | The last cacheable one | The one you pick |
| Shape of `system` when caching it | May be a plain string | Array of text blocks |
| When to use it | Recommended starting point | Fine-grained control |